Computer use, once enabled in Claude Desktop, is put to work from a session. Open Claude Cowork or Claude Code in the desktop app, start a session, and ask Claude for something that involves an app on your computer, such as testing your own app in a phone simulator. Claude requests permission to access that app before it goes ahead. Computer use is a beta feature on macOS and Windows for Pro, Max, and Ultra plans.